**The productivity plugin's `.mcp.json`**

`.mcp.json` is the file in the productivity plugin of anthropics/knowledge-work-plugins that pre-configures specific MCP servers, the connectors that link the plugin to outside tools. Those pre-configured servers are not the only ones that can be used. The plugin groups tools by category, such as chat or project tracker, and its CONNECTORS.md says that any MCP server in the same category works.